**Q: Can Claude work a problem out before committing to a reply? And if so, am I forced to receive all of that working, or can I dial it back?**

The Claude API feature you want is thinking. It lets Claude reason through a problem first and answer afterward, and how much of the reasoning you see is your choice as the developer. You configure it with the `thinking` field.

Reasoning arrives in `thinking` blocks, and a response can also contain `redacted_thinking` blocks. One possible design is to stream a summary of the thinking as it arrives and then show the answer.

If you add tools, return every `thinking` and `redacted_thinking` block unchanged and in order with the tool result, since Claude needs the reasoning that led to the call.